Owners with a working campaign often want to double its budget, but a jump that large resets the ad platform's learning, so results decline before they improve. Raises are therefore capped at 20-30% at a time, and are made only when the campaign has 30+ days of history, a stable or improving cost per result, and a frequency, meaning repeat views per person, under 3. This guidance, along with the instruction that Claude explain the cap to the owner, is in the Change Playbook of the ad-manager skill in Anthropic's small-business plugin.